# Decision guide: three "ask once" questions in payroll-prep

In three situations, the payroll-prep skill in Anthropic's Small Business plugin directs Claude to put a single question to the business owner instead of assuming an answer.

## Is lunch already deducted?

An uploaded timesheet does not reveal whether lunch has been netted out, so breaks can be deducted twice or not at all. Half an hour a day across five people for two weeks comes to 25 hours. The skill's question is: "Does this sheet already take out lunch, or should I?"

- Whichever answer comes back, Claude should apply it consistently.
- The run sheet, which the owner reviews for the payroll run, should state which way Claude went.

## Does the business accrue?

A pay period that ends on the 31st with a pay date on the 4th sits in two months. A wrong guess either understates the month's labor cost or puts the cash in the wrong period. Posting the whole entry to the period end date, because the work happened then, is the mistake to avoid.

- In either case, cash is posted to the pay date.
- If the business accrues, the wages are split.
- If it does not, Claude is told not to invent accrual entries for books that have never had them.

## What is the burden rate?

The burden rate is the loading applied on top of raw wages when labor is allocated to jobs. The skill rules out using a standard multiplier to make job costs look complete. All job margins inherit the figure, so a guess such as 22% skews them in one direction, the hardest kind of error to spot.

- Claude allocates raw wages and labels them as raw.
- After the owner supplies a rate, Claude is to remember it.